**Q: My MCPB bundle runs fine on my development laptop. I suspect that doesn't prove much and I should try it on a clean computer. True?**

True. The build-mcpb skill in the mcp-server-dev plugin advises testing on a machine without your development toolchain before you ship. An MCPB bundle is a local MCP server packaged with its runtime, and it is supposed to run for users who have no Node, Python or other toolchain set up. The skill says that "works on my machine" failures in MCPB almost always trace to a dependency that wasn't actually bundled. A machine without your toolchain is where that kind of missing dependency shows up.